**Q: I'm writing a parser for the response from archiving a workspace. Which top-level fields should I expect?**

Archive Workspace (`POST /v1/organizations/workspaces/{workspace_id}/archive`) in the Claude API's beta organization API returns a `BetaWorkspace` object. Anthropic's example HTTP 200 response has twelve top-level fields: `id`, `archived_at`, `compartment_id`, `created_at`, `data_residency`, `display_color`, `external_key_id`, `name`, `tags`, `type`, `user_profile_id` and `inference_data_privacy`.

In that example, three fields are nested objects: `data_residency`, `tags` and `inference_data_privacy`. The others are strings, such as `"#6C5BB9"` for `display_color`, `"Workspace Name"` for `name`, and `"ekey_01SDCCSbTxrXDpWc1phhtcfK"` for `external_key_id`. The example `tags` object is `{"env": "prod", "team": "platform"}`.